Priya runs operations for a small logistics firm, and she spends her first half hour each day clicking between her calendar, inbox and chat to work out what matters. By evening she has no record of what she finished. She wants one page to read when she arrives and a short summary when she leaves.

Claude Cowork fits this need, and Claude Academy describes the workflow in a use case called "Daily bookends." The workflow produces two pieces. The first is a one-page briefing that starts the workday. The second is a wrap that closes the day by recording what got done, what slipped and what tomorrow opens with. Claude Academy lists the use case as taking about 10 minutes, so Priya can work through it in a gap between meetings.